**Q: I assumed anything that goes wrong with an MCP task comes back as a JSON-RPC error. Is that right?**

Only some problems do. SEP-1686, the Tasks proposal for the Model Context Protocol (created 2025-10-20), separates errors into two mechanisms.

Protocol errors are standard JSON-RPC errors for protocol-level issues, such as asking `tasks/get` about a task ID that doesn't exist. Task execution errors are failures in the underlying request, and they are reported through the task's status instead. A client that watches only for JSON-RPC errors will therefore miss execution failures, so it also needs to check the `status` value that `tasks/get` returns.

SEP-1686 preserves the experimental tasks feature of the `2025-11-25` specification as a historical record, and the current MCP specification holds the authoritative requirements.